**`q.reloadPlugins({ addPlugins })`: a worked call**

`reloadPlugins()` with `addPlugins` loads a plugin folder into a running TypeScript Agent SDK query, here named `q`:

```typescript
const result = await q.reloadPlugins({
  addPlugins: [{ type: "local", path: "/opt/my-app/plugins/reports" }]
});

console.log(result.plugins.map((plugin) => plugin.path));
```

The last line prints the install path of every plugin loaded in the session when the call returns. A successful load puts `/opt/my-app/plugins/reports` in that list, adds the plugin's commands to `result.commands`, and adds its subagents to `result.agents`. Agent SDK v0.3.301 or later and Claude Code v2.1.301 or later are required.